**Q: I always assumed claude.ai connectors could only be started from the website. Can I kick one off from my shell?**

Yes, Claude Code can start the process. `claude mcp add --web <name> <url>` takes a remote Model Context Protocol (MCP) server and adds it to your claude.ai account as a connector:

```bash
claude mcp add --web notion https://mcp.notion.com/mcp
```

The website still plays a part, since the command sends you to claude.ai to finish adding the connector. The minimum version depends on your plan. Claude Code v2.1.330 or later is required in general, and on Team and Enterprise plans you need v2.1.332 or later.